Routine runs in Claude Code, both scheduled ones and those started with Run now, were changed in version 2.1.292 to publish a new artifact that only the user can see without asking for approval. Artifacts that request connectors or other access still ask. The Artifact tool's listing was improved too: Claude sees how many published artifacts the user has and can list up to 200 at once instead of 50.